# Questions about image sources in the Claude API C# SDK

**Does a picture have to be encoded before Claude can receive it?**

Only if you send its bytes inline. In the C# SDK every image travels as an `ImageBlockParam`, and that block's `Source` property accepts one of three types. `Base64ImageSource` carries the image data itself as base64 text. `UrlImageSource` carries a web address. `FileImageSource` carries the id of a file in the Files API.

**My product photos already have URLs. What do I write?**

Set `Url` on a `UrlImageSource` and assign that object to `Source`:

```csharp
new ImageBlockParam { Source = new UrlImageSource { Url = "https://example.com/chart.jpg" } }
```

**I have a Files API id for the image. Which type applies?**

Use `FileImageSource`. Of the three source types, it is the one meant for a Files API id.

**Where does the image block go?**

It goes in the `Content` of a `UserMessageParam`, next to any other blocks such as a `TextBlockParam` that holds your question.

**Can I write that content with C# collection expression brackets?**

No. `Content = [ ... ]` on the message fails to compile with error CS9174. A message made of several blocks needs the list type spelled out:

```csharp
new UserMessageParam
{
    Content = new List<ContentBlockParam>
    {
        new ImageBlockParam { Source = new UrlImageSource { Url = "https://example.com/chart.jpg" } },
        new TextBlockParam { Text = "Summarize this chart in one sentence." },
    },
}
```

The same `new List<ContentBlockParam> { ... }` form holds images, documents and text, in whatever mix the message needs. `List<T>` comes from `System.Collections.Generic`, and the block types are used with the `Anthropic.Models.Messages` namespace imported.